**Sunny? Overcast? What do those words mean in oncall-kit's weather log?**

They are moods, the single label that the weather routine uses to summarize system health for an on-call channel. The fictional `weather-week.md` example in anthropics/oncall-kit shows moods such as `sunny`, `partly_cloudy` and `overcast`, and the tiers come from the tier table in `ONCALL.md`. In that log, a decline rate at 1.9× baseline and climbing is classed as overcast per that table.

Computing a mood does not automatically produce a message. The routine checks its gates, the conditions that justify a post, and when a full cycle finds that none fired, it skips. The logged reason is "channel picture current", meaning the channel already reflects the state of things.